Three different forecasts for the same healthcare services company land on a committee member's desk, and she cannot see what separates them or why anyone changed management's numbers. Anthropic's datapack-builder skill, in the investment-banking plugin of the financial-services repository, requires an assumptions schedule to document its scenarios: the Management Case, the risk-adjusted Base Case and the optional Downside Case. The schedule shows the key assumptions by scenario, namely revenue growth, margins and capex % (capital spending as a percentage). It gives the rationale for each adjustment and includes sensitivity analysis on key variables. Historical forecast accuracy appears if it is available, and the schedule also includes a comparison to industry benchmarks. Scenario building, and therefore this schedule, applies when projections are included in the materials.